**Q: My invite calls to the Claude API sometimes fail with a 400. How do I work out the reason in code?**

Read `error.details.error_code` in the response body. The Create Invite endpoint (`POST /v1/organizations/invites`) puts its specific error code there. These codes come with HTTP status 400:

- `already_member`
- `cannot_invite_emails_with_unverified_domains`
- `email_domain_not_allowed`
- `invite_already_exists`
- `org_member_limit_exceeded`
- `rbac_group_grants_owner_access`
- `rbac_group_owner_access_unconfirmed`

One endpoint-specific code uses a different status: `sandbox_egress_restricted` comes with HTTP status 403. Because seven codes share status 400, the status alone won't identify the cause. The endpoint can also return the general HTTP errors that any method of the Claude API can return, so include a fallback branch for failures that match none of these codes.